**First browser agent here. My browser runs on my server, so how do I tell Claude which tabs exist?**

You describe them in a `browser_state` content block inside your `tool_result`. The Claude API's browser use tool (`browser_toolset_20260801`) runs every call in your application, which is the source of truth for tabs. The block has a type, a `tabs` array, and an optional `state_changes` array for side effects such as newly opened tabs:

```json
{
  "type": "browser_state",
  "tabs": [
    {
      "tab_id": "tab-1",
      "title": "Documentation",
      "url": "https://example.com/docs",
      "active": true
    }
  ]
}
```

This JSON never reaches Claude as is. The API renders text from it, Claude reads that text, and Claude then names a tab by its `tab_id`, for example when calling `switch_tab`.